Magnific's internal AI gateway is the layer through which every team at the AI creative platform calls models. Because of it, making Claude Opus the default was a configuration change. Francisco Castro, Magnific's VP of Engineering, said: "Claude sits behind our existing AI gateway, so a new integration takes days, not weeks." He also said that "Enabling a new Claude model for every team is now an infrastructure-as-code change."